Marcus monitors a book of securitized commercial mortgage investments, and one loan has caught his attention. A summary line is not enough for him. He wants to see how full the building is, what its leases look like, and whether the loan has been flagged.

TreppMCP, Trepp's connector on the Claude marketplace, has a data layer built for going below the summary. It lets users drill into financials, occupancy, leases, loan terms, servicing and watchlist status, collateral exposure and bond-level detail. Marcus can begin with the property's occupancy, leases and financials, move on to the loan terms, and then check servicing and watchlist status. Because collateral exposure and bond-level detail are also covered, he can continue to the securities side of his question through the same connector.